Cost per task for a decomposed agent, as the Claude Cookbook's cost optimization guide (August 9, 2026) measures it, is the sum over every Claude API call in the pipeline. The Python function `adjudicate_decomposed` accumulates each subagent's cost `c` and request count `n`, then adds the Sonnet orchestrator's response `r`:

```python
line, c, _, n = subagent(f"Claim {claim['id']}: {task}", tools)
cost += c
turns += n
# after the orchestrator call
return verdict, cost + usage_cost(r.usage, SONNET), turns + 1
```

`subagent` and `usage_cost` are the notebook's own helpers: one runs a Haiku tool loop, the other prices a response's usage.